Priya maintains a small weather-lookup MCP server and has already committed `.github/workflows/publish-mcp.yml` to her repository. She merged her changes, opened the Actions tab, and saw nothing running. She wants to know what actually starts a release.

The example GitHub Actions workflow for publishing to the MCP Registry, which is in preview, listens for pushed version tags rather than for merges. Its trigger matches tags that begin with `v`:

```yaml
on:
  push:
    tags: ["v*"] # Triggers on version tags like v1.0.0
```

To start it, Priya creates a version tag locally and then pushes that tag to GitHub:

```bash
git tag v1.0.0
git push origin v1.0.0
```

Both commands matter. The first one creates the tag, and the second one delivers it to the remote, which is the push event that sets the publishing workflow in motion.